**Giving Claude context from Slack**

Context for streamlining a user's work can come from what is already in Slack. Messages, channels, threads, files, and users are all things Claude can search for and retrieve there through an integration offered in the Claude marketplace. That integration is the Slack connector, and the claim that such retrieval gives Claude the context to streamline the user's work comes from the connector's own listing.